**Q: My team pulls files from Google Drive into Claude all day, so the connector download count should reflect that, shouldn't it?**

It won't. In `GET /v1/organizations/analytics/users` (Claude Enterprise plan, API key with `read:analytics`), `connector_file_download_count` counts a user's completed connector file downloads into any product, and `connector_file_upload_count` counts completed connector file uploads from any product. File content that a connector takes or returns inside a tool call does not count toward either field, and that rule leaves out the Google Drive, Gmail and Microsoft 365 connectors.

A second gap affects both counters: a transfer made on a day when the user had no other activity is not reported. Both fields are counted from 2026-12-14.